A spawn script that starts a sandbox without handing over the per-session `secret` causes work items to fail for sessions with memory stores in a self-hosted Claude Managed Agents environment. An organization that doesn't have memory enabled for self-hosted environments sees the same failure. The remedy is to pass `ANTHROPIC_WORK_SECRET` through to the sandbox, and support is the next step when a worker that both polls and runs in a single process keeps failing this way. The worker's log identifies the case with `the work item carried no sessions token`, which Go names `ErrSessionMemoryNoToken`.